**I assumed a GitHub repo gets configured on the agent definition in Claude Managed Agents. Which field of `agents.create` takes the URL?**

The repository is attached when you create the session (one run of the agent). In the TypeScript SDK, add a `github_repository` entry to the `resources` array of `client.beta.sessions.create`:

```typescript
const session = await client.beta.sessions.create({
  agent: { type: "agent", id: agent.id, version: agent.version },
  environment_id: environment.id,
  async_tools: { type: "enabled" },
  resources: [
    {
      type: "github_repository",
      url: "https://github.com/owner/repo",
      mount_path: "/workspace/repo",
      authorization_token: process.env.GITHUB_TOKEN,
      checkout: { type: "branch", name: "main" },
    },
  ],
});
```

The `url` identifies the repository and `mount_path` sets where it is mounted, here `/workspace/repo`. The `authorization_token` is read from the `GITHUB_TOKEN` environment variable in this example, and `checkout` selects the `main` branch. The `agent` and `environment` objects are ones you created beforehand.